A technical writer asks Claude Code to check whether an old product name survives anywhere in her Windows docs repository. The `findstr` search ends with exit code 1, and she has always read a nonzero code as trouble.

For some commands, 1 is an answer. Claude Code's PowerShell tool, which runs PowerShell commands natively, can count exit code 1 as a normal result from `grep`, `rg`, `egrep`, `fgrep`, `findstr`, `git grep`, and `git diff`. The six search commands use it to say that nothing matched, so in her case the old name wasn't found. From `git diff`, the same code means that the files differ. The wording is "can count" for a reason: an `rg` or `grep` search inside a longer command may still show `Error: Exit code 1`.